**Which TypeScript Agent SDK version brought Fable into the model types**

A developer looking for the Fable model in the model types of the Claude Agent SDK for TypeScript needs release 0.3.170 or a later one. That release made two additions to the types, a model name and an alias. The alias is the single word `fable`, and the model name is `claude-fable-5`.